The Claude Android widget, available on Android 8.0 Oreo and above, has three quick-access buttons:

- The primary chat button, marked with Claude's spark icon, starts a new conversation.
- The camera button captures images and shares them with Claude.
- The microphone button is for voice dictation.

Interactions started from any of the three count toward the user's usage limit.